Base64 image input is the Claude API pattern for asking about a PNG stored on disk. In TypeScript, the file is read with `fs.readFileSync` and converted with `.toString("base64")`. The resulting string becomes `data` in an image block whose source has `type: "base64"` and `media_type: "image/png"`, and a text block carries the question.

```typescript
import fs from "fs";

const imageData = fs.readFileSync("image.png").toString("base64");

const response = await client.messages.create({
  model: "claude-opus-5-6",
  max_tokens: 16000,
  messages: [
    {
      role: "user",
      content: [
        {
          type: "image",
          source: { type: "base64", media_type: "image/png", data: imageData },
        },
        { type: "text", text: "What's in this image?" },
      ],
    },
  ],
});
```